The owner of a furniture-configurator shop asks a simple question: how much are our discounts on Claude saving us? The developer has been comparing bills against a price list by hand.

Each row from the cost endpoint of the Usage and Cost Analytics API (beta), `GET /v1/organizations/analytics/cost`, holds both numbers. `list_amount` is the cost at list prices. `amount` is the cost after discounts, before any credits are applied, so credits play no part in the difference. Both are decimal strings in cents with six decimal places, and `currency` is always `"USD"`. An `amount` of `"41280.000000"` is $412.80. Against a `list_amount` of `"51600.000000"` ($516.00), the saving is $103.20. In Python:

```python
from decimal import Decimal
import anthropic

client = anthropic.Anthropic()

for row in client.beta.organization.analytics.cost.list(
    starting_at="2026-09-01T00:00:00Z",
    ending_at="2026-10-01T00:00:00Z",
):
    saved = Decimal(row.cost.list_amount) - Decimal(row.cost.amount)
    print(f"Saved ${saved / 100:.2f}")
```